**Does it change what I can promise in a Claude API savings proposal if the app logs token usage versus if it doesn't?**

Yes, it changes the unit you report in. Each cost lever gets a ceiling, meaning the most it could save. When the application logs `response.usage` per request, you can state each ceiling as a percentage of the current bill. A bill total reported by the user supports the same percentage form. If all you have is the request-building code, with no logs, no usage or cost reports and no bill total, you're limited to relative buckets such as "largest / medium / small" or an order-of-magnitude band, without specific figures. That gap is the reason to ask about logs before ranking anything.